`allowedWorkspaceFolders` lists the allowed roots for Claude Desktop Code sessions. The app won't start a Code session in a folder outside an allowed root. Where the sandbox is running, shell commands also can't create or change most files beyond those roots. Reading is a different matter: those commands can still read files outside the roots unless the `blockReadsOutsideWorkingDirectories` key or a `Read(…)` rule hides them.